**Decision Guide: Should This Use Case Become an Agent?**

Most enterprises that Anthropic's forward deployed engineering (FDE) team works with have anywhere from tens to hundreds of proposed agentic use cases. The team's first job is to help narrow that backlog to the use cases that are high value and ready to build. Each candidate faces two checkpoints: Checkpoint 1 asks whether it is agent-shaped, through a technical and a commercial lens, and Checkpoint 2 asks whether it is ready to build. The two answers sort it into Build, Delay, Redirect or Backlog, and only Build advances to the phase called Discover and design. This guide follows Checkpoint 1 as described in December 2026.

**Does an existing Claude product already cover the task?** If so, the FDE team suggests starting there.

**Would a different tool do the job better?** The team says these are often the better fit:

| Kind of work | Often better |
|---|---|
| Prediction | An ML model |
| Optimization | An OR solver |
| Fully deterministic workflow | Plain code |
| One-pass classification or summarization | A single API call |

**Which steps need judgment?** Most real processes mix solution types, so the team judges them step by step and recommends code wherever deterministic rules are enough. A claim review, for instance, usually combines deterministic steps, a few judgment calls, and a lot of fetching and formatting. A common failure is building an agent for work that proves fully deterministic once someone writes the rules down.

**Does it pass the checklist?** With simpler options ruled out, apply the "should this be an agent?" checklist, which covers technical shape (can an agent do this work well?) and commercial shape (should we build it?). A good candidate both leverages the reasoning capabilities of models and gives the business real impact. An answer of yes, or mostly yes, means the team advises an agent build.